Fixing a Claude Managed Agents agent flagged by risk detection involves more than the agent and its sessions, because other things may still point at the version from before the fix. Besides updating or archiving each existing session, the administrator checks for those references. The ones to update are any coordinators and clients that pin the old version of the agent.